Removing `thread` and sending the whole conversation is the fix when a Claude API call that uses message threads is rejected under zero data retention (ZDR). Message threads are not ZDR eligible, and under both Legacy ZDR and the beta EFS ZDR the API refuses some `/v1/messages` requests that carry `thread`. The rejection is recognizable by its status and error: `400` with `thread_unsupported_request`.